Fixture lists for an amateur football league come from a C# agent on the Anthropic SDK tool runner, and every answer has to follow a JSON format set in `OutputConfig.Format`. When the developer calls `CompactBeforeNextTurn()` to shorten a long scheduling session, the summary request comes back as a 400. He considers clearing the format setting himself before each summary.

The runner is meant to handle this. On-demand compaction (beta, header `compact-2026-09-04`) has Claude write a summary in place of a reply, and the API rejects three output controls on such a request: `stop_sequences`, `output_config.format`, and a `tool_choice` of type `any` or `tool`. The runner drops them from the compaction request and restores them on later requests, so the fixtures keep their format.

A 400 caused by one of these controls on the compaction request calls for an upgrade to the latest version of the SDK.